Priya is building a booking app for a yoga studio on her own, with Supabase as the backend. She already writes code with Claude Code and wants to know whether Supabase has a sanctioned way to bring her database, sign-in and file storage work into that same session.

The Claude plugin marketplace lists a Supabase plugin, and it is the official Supabase plugin for Claude Code. It bundles two things: Supabase skills and MCP access, meaning access through the Model Context Protocol. Together they cover five areas: project management, database work, auth, storage, and Postgres best practices. For Priya, the class schedule falls under database work, member sign-in falls under auth, and instructor photos fall under storage, so a single plugin addresses each part of the backend she asked about.